`x-should-retry` takes priority over the HTTP status when the Anthropic Go SDK decides whether to repeat a request. If a response includes this header, set to `true` or `false`, the SDK does what it says. That rule applies to most methods, such as `client.Messages.New()`. Some create methods, such as `client.Beta.Agents.New()`, are stricter: apart from a 429 response or a failure to connect, they return the error without a retry even if the response has `x-should-retry: true`.